**Q: My understanding is that Anthropic's October 20, 2026 Claude for Financial Advisors webinar was meant to cover both client data handling and what admins can lock down on connectors. Is that correct?**

That is correct; both topics appeared on the announced agenda. On data, Anthropic said the session would explain how client data and PII (personally identifiable information) are handled in Cowork and through connectors, and it named three points specifically: retention, model training and Anthropic's own access to a customer's data. On administration, the agenda promised a look at the controls available for connectors and plugins, including read versus write access, permissions, and how those permissions can be revoked. These were the topics announced in advance for the wealth management audience, with Anthropic's Dor Fledel as the speaker.